**Avoiding an apology to a happy customer**

Picture a customer who writes a glowing review and gets a draft reply from Claude that says sorry. This can happen when all the sample replies in the prompt were written in response to complaints. To guard against it on Claude Platform, look at the messages Claude will face and pick samples across that range, for instance a question, a compliment and a complaint. The guideline for prompt examples is to include different kinds of messages.